Priya manages rights for a folk songwriter and thinks someone using Claude is copying the songwriter's lyrics. She has drafted her complaint but does not know where to send it, and she is about to paste it into a chat with Claude in the hope that it gets passed along.

Anthropic names two ways to submit a notice of copyright infringement by a Claude user. The first is online: the Anthropic Privacy Center article titled "I think a user is infringing my copyright. How do I report it?" links to a form for these notices. The second is postal mail, sent to Anthropic PBC, 548 Market Street, PMB 90375, San Francisco, CA 94104-5401, Attn: Legal / Copyright Agent.

Priya can pick either channel. Her written claim needs a signature, and Anthropic accepts a physical or an electronic one.